**My app has a thinking toggle that users can flip while the agent is still running tools. When should the new value take effect?**

Hold it until the current turn is over. In the Claude API, an assistant turn covers the whole tool loop and runs with a single thinking setting, so apply the new `thinking` value on the next turn, after Claude's full response.

Changing it between a tool call and its result fails quietly, with no error returned. The API serves that request with thinking off, and it can strip thinking blocks that would otherwise make the turn invalid. Cached messages miss as well. Since a successful status tells you nothing here, check the response for `thinking` blocks when you need to confirm that Claude thought.